`messages` is the argument of `client.messages.create(...)` that carries the prompt in Anthropic's Python ticket routing code for the Claude API. It holds a list with exactly one entry. That entry has the role `user`, and its `content` is `classification_prompt`, the full classification prompt with the support ticket's text already inserted by an f-string.

```python
message = client.messages.create(
    model=DEFAULT_MODEL,
    max_tokens=2048,
    output_config={"effort": "low"},
    messages=[{"role": "user", "content": classification_prompt}],
    stream=False,
)
```